**Structuring an AI center of excellence**

Anthropic's Enterprise AI Transformation Guide for Life Sciences sets two structural principles for AI centers of excellence, which are specialized teams dedicated to sustaining and expanding AI capability. They should have clear accountability, and they should have cross-functional representation that prevents siloed thinking. This guidance appears in the guide's Step 3, "Scale impact."